**Q: One of my custom skills isn't working, and I suspect a hook matcher is wrong too. Does Claude Code show configuration problems anywhere?**

Run `/status`. Claude Code 2.1.327, released November 17, 2026, added a list of problems to that command. The list covers:

- broken agent, skill, command and output style files
- keybinding errors
- an unavailable sandbox
- ignored permission settings
- hook matchers that never match

A broken skill file and a matcher that never matches both fall within it. The same release added a note in `/config` that appears when other settings override a row, which helps when a value shown there isn't the one taking effect.